**Q: We've used Terraform for years but are only now pulling in Claude Managed Agents. When an agent is allowed to spawn threads, what does the data source expose about the agents it can use for that?**

Two read-only attributes cover this, both under `items.multiagent.multiagent_20261001.subagents.enabled` in the Anthropic Terraform provider's `anthropic_beta_agents` data source. One is `inline_agents`, which reports whether the agent can define inline agents when it spawns session threads; inline agents are not saved. The other is `predefined_agents`, an Attributes List of saved agents that this agent can spawn as session threads, with each one resolved to a specific version. Their parent, `subagents`, is the setting for whether the agent can spawn session threads at all, and these two attributes appear in its `enabled` block.